The building's router is off limits to tenants, which stalls a developer at a small escape-room business. Her usual trick for letting an outside service reach a local program is port forwarding, and she wants Claude to call the room-reset tools on the back-office computer.

MCP tunnels on Claude Platform fit, because the quickstart makes its sample MCP server reachable from Claude with nothing listening on a public port. The feature is in research preview and needs an access request. The machine does need Docker, Docker Compose and outbound internet access.

The quickstart's `docker-compose.yaml` defines three services and publishes no ports for any of them. Two form the tunnel stack (`mcp-proxy` and `cloudflared`), and `hello-mcp` is the sample server. Each carries the same restart policy:

```yaml
restart: unless-stopped
```

Claude reaches the sample at `https://echo.<your-tunnel-domain>/mcp`.